Getting from a bare Go `err` to a decision about a failed Claude API message request takes an unwrap. The code confirms that the error is non-nil, declares a variable of the Go SDK's API error type, and lets the standard library fill it. When that works, the HTTP status selects a branch, with a fallback for unlisted statuses. In code, this is `errors.As` into `*anthropic.Error`, then a `switch` on `StatusCode`.

```go
_, err := client.Messages.New(ctx, params)
if err != nil {
    var apierr *anthropic.Error
    if errors.As(err, &apierr) {
        switch apierr.StatusCode {
        case 404: // fix the model ID or resource
        case 429: // wait, then retry
        default: // any other API error
        }
    } else {
        // transport failure
    }
}
```